# Code review: an authorization handler that branches on where the user came from

**Feature under review:** sign-up with Claude from a connector (beta; parameters can change). The Python function below runs on our authorization server.

```python
def first_step(params, came_from):
    if came_from == "directory":
        return show_login_form()
    if params.get("idp_hint") == "claude":
        return grant_access()
    return show_login_form()
```

**Comment 1: delete the `came_from` branch.** Claude sends an identical request to our authorization server from every place that displays the **Continue with Claude** dialog box. A single code path serves all of them.

**Comment 2: the parameter check is the right signal.** Claude includes `idp_hint=claude` when the person picks **Continue with Claude**, and it omits the parameter when they pick **Use a different login**. The parameter asks us to bypass our login form and sign the person in with Claude. The first branch currently shows the form to people who asked to skip it.

**Comment 3: `grant_access()` comes too early.** Two requests are involved, and one is nested in the other. The outer one is Claude's request to us, which asks for access to the person's account in our product. The inner one is our own sign-in request to `auth.claude.com`, which asks who the person is and which the person approves on Claude's approval page. The handler should start that inner request here, since the hint alone doesn't identify anyone.

**Comment 4: the permission screen is missing.** The feature requires us to have a page where a person allows an OAuth client, Claude in this case, to access their account with us. Claude's approval page handles our sign-in request, so it doesn't stand in for that screen.

**Verdict:** changes requested.